Tools, prompts and resources from a Model Context Protocol (MCP) server arrive as MCP types, and a request to the Claude API needs Claude API types. Developers using the Anthropic TypeScript SDK can skip much of that conversion code, since the beta path `@anthropic-ai/sdk/helpers/beta/mcp` exports helpers for it: `mcpTools` for tools, `mcpMessages` for prompts, and both `mcpResourceToContent` and `mcpResourceToFile` for resources.

```typescript
import { mcpMessages, mcpResourceToContent, mcpResourceToFile, mcpTools } from "@anthropic-ai/sdk/helpers/beta/mcp";
```